An operations analyst at a plant that runs overnight receives a stoppage row with no indication of which day it counts toward, and another whose start time carries no time zone. She asks whether the report can just make a sensible guess. Under the downtime record contract of Anthropic's claude-for-manufacturing plugin, the `daily-production-report` skill blocks both rows. A missing `production_day` blocks that row because it cannot be attributed to a day, and guessing moves output between days. A `started_at` timestamp that is naive (without a zone) or unresolved also blocks that row, per rule 4 of the shared contract rules. A valid pair looks like this:

```yaml
started_at: 2026-09-08T09:12:00-04:00
production_day: 2026-09-08
```